# Recipe: Extending a TypeScript Agent with a Partner's Repository

**Goal.** Run a Claude Managed Agents agent (beta `managed-agents-2026-04-01`) that has two skills attached to its definition, and let a cloud sandbox session add the skills kept in a partner's GitHub repository. A skill is a reusable resource of workflows and context that the agent uses when it is relevant.

**Step 1: Define the agent.** With the TypeScript SDK, all fields travel in a single object:

```ts
const agent = await client.beta.agents.create(
  {
    name: "Financial Agent",
    model: "claude-opus-5-6",
    system: "You are a financial analysis agent.",
    skills: [
      { type: "anthropic", skill_id: "xlsx" },
      { type: "custom", skill_id: "skill_abc123", version: "latest" },
    ],
  }
);
```

The agent now has Anthropic's `xlsx` skill and your organization's skill `skill_abc123`. Python supplies the same fields as keyword arguments to `client.beta.agents.create()`.

**Step 2: Audit the partner's `.claude/skills/` directory.** People outside your team commit there. A contributor, a merged external PR or a compromised dependency can add or alter a skill, and the platform loads it at session start with no review. Tools such as `bash` and `web_fetch` let planted instructions act. Proceed only if you trust the repository.

**Step 3: Mount the repository when the session starts.** Use a `github_repository` resource. The partner's skills need no entry in the `skills` array, because that array holds attached skills and repository skills arrive through the session's resource. Self-hosted sandboxes don't support this resource.

**Step 4: Expect duplicates to coexist.** If a partner skill has the same name as your custom skill, neither disappears. The agent receives both, each announced with its own path. The same holds for a name shared between two mounted repositories.